Nadia wrote a small program that builds each department's Claude Code policy at startup. After she deployed it, the sign-in restrictions in the company's policy file stopped applying, although nobody had edited the file.

Her program is a policy helper: an executable that an MDM policy or managed settings file names in `policyHelper`, and that Claude Code runs at startup to compute managed settings. When the selected source configures a helper and it emits a `managedSettings` object, that output replaces most settings in the policy or file.

To keep the login rules in force, Nadia copies the values of these keys from the policy or file into the helper's `managedSettings` output:

- `forceLoginOrgUUID`
- `forceLoginMethod`
- `forceLoginGatewayUrl`
- `gatewayInternalNetworks`

The emitted object is the only managed settings for the session apart from a few keys, and that includes keys Claude Code otherwise reads from every admin source.